**`ANTHROPIC_API_KEY not found` and the missing beta header error**

The troubleshooting guide in the Claude Skills Cookbook (skills/README.md in anthropics/claude-cookbooks) covers two setup errors. `ValueError: ANTHROPIC_API_KEY not found` is fixed by copying `.env.example` to `.env` and adding the API key. `Error: Skills feature requires beta header` is fixed by making sure the correct beta headers are used, as shown in the cookbook's notebooks.

```bash
cp .env.example .env
# Edit .env and add your ANTHROPIC_API_KEY
```